# How to make a first request to the Claude for Government Analytics API

The Analytics API returns a Claude for Government organization's token usage and estimated cost over HTTP. It starts out switched off, so the first steps happen in the organization admin portal.

1. Open **Settings > Config**. Under **Admin Console**, expand **Analytics API**, turn on the switch, and click **Save changes**. A setting marked **Locked by your tenant** can be changed only by a tenant administrator.
2. Create an admin API key and select **Usage and cost reports** for it.
3. Note your Claude for Government host, which is the domain name in the portal's address. You can also copy the full address and a sample curl command from **Calling the Analytics API** under **Settings > Admin API keys**.
4. Pick a path. Token usage is at `/gateway-api/v1/organizations/analytics/usage` and estimated cost is at `/gateway-api/v1/organizations/analytics/cost`.
5. Send a GET request with two headers: `x-api-key` with the admin API key, and `anthropic-beta: analytics-usage-cost-2026-08-24`, which every request needs while the API is in beta.

This command asks for a week of token usage, one row per model:

```bash
curl --globoff \
  "https://<claude-for-government-host>/gateway-api/v1/organizations/analytics/usage?starting_at=2026-10-31T00:00:00Z&ending_at=2026-11-07T00:00:00Z&group_by[]=model" \
  -H "x-api-key: <your-admin-api-key>" \
  -H "anthropic-beta: analytics-usage-cost-2026-08-24"
```

The `--globoff` option stops curl from interpreting the square brackets in `group_by[]`. Any parameter whose name ends in `[]` accepts more than one value, and you supply them by repeating the parameter, as in `products[]=desktop&products[]=m365`.

Expect a wait, because the answer can take nearly a minute to arrive. When you move the request into your own client, give it a timeout of 60 seconds or more.